**I assumed the 2026-10-21 release only touched Messages and admin endpoints. Our adoption dashboard runs on the Claude Enterprise Analytics API, so we're safe, right?**

The Claude Enterprise Analytics API changed in Claude API version `2026-10-21` as well, with two fields replaced:

- In the per-user usage report and the per-user cost report, `actor.email` was removed. Use `actor.email_address`.
- In the activity summaries response, `summaries` was removed. Use `data`.

A dashboard that labels people by `actor.email`, or that reads activity from `summaries`, will not find those fields once its requests carry `anthropic-version: 2026-10-21`. Update both lookups as part of the same change that moves the version header.